`contact_center_voice_call:read:admin` is one of Zoom's classic OAuth scopes, grouped under ContactCenter in the classic-scopes reference of the partner-built Zoom plugin for Claude (GitHub repository anthropics/knowledge-work-plugins). Its description reads "view voice call information". A single API is associated with it: List voice call logs. The neighbouring scope `contact_center_voice_call:master` lists that same API for a sub account's voice call information.